**Describing your own function to Claude**

Kwame already has a function that fetches share prices for his investing club's website. He wants Claude to know that it exists and what argument it takes.

In the Claude API, he lists it in the `tools` array as a client tool, one that he runs himself. The definition includes a `name`, a `description` (optional but strongly recommended) and an `input_schema`. That last field is a JSON schema for the `input` shape the model will produce in `tool_use` blocks, which represent its use of the tool.

```json
[
  {
    "name": "get_stock_price",
    "description": "Get the current stock price for a given ticker symbol.",
    "input_schema": {
      "type": "object",
      "properties": {"ticker": {"type": "string"}},
      "required": ["ticker"]
    }
  }
]
```

Server tools, such as the web search tool, are the other type, and each has its own behavior. `POST /v1/messages/count_tokens` accepts `tools` and includes them in its count.